The Seats page in Claude for Government is where a tenant administrator gives seats to a newly added organization, a step required before people can use that organization. There is one exception, which depends on the organization's billing account, the account that funds it. When that billing account has no pool of seats, the organization needs a seat tier of its own instead.